**Where do the signing keys come from?**

Hana pasted a public key into her translation connector's configuration so it could verify sign-in tokens from Claude. Enterprise Managed Auth (Claude Team and Enterprise plans) rules out pinning a key like this. Her authorization server should discover keys for each identity assertion, the signed JWT that Claude presents, after confirming that `iss` is trusted:

1. Fetch `<iss>/.well-known/openid-configuration`.
2. Confirm that its `issuer` equals `iss`.
3. Fetch the key set from its `jwks_uri`.

A Claude issuer's document isn't a full OpenID Connect configuration, so Hana reads `issuer` and `jwks_uri` from it herself. She ignores any key or key URL in the assertion's header. Keys can be cached as long as the response headers allow, and she fetches them again whenever an unknown `kid` appears.